**The Claude Tag API accepted my GitHub host, so why isn't the credential being used?**

Acceptance of a host doesn't mean that the credential will be applied. In the Claude Tag API (beta, Claude Enterprise organizations only), Bundle credentials don't apply to requests that domain entries don't cover, yet the API still lets you save those hosts in `allowed_hosts`. The add request can therefore succeed while the credential has no effect on those requests.

In an environment that Anthropic hosts, the uncovered requests include two kinds: requests to GitHub, and requests that come from Claude's fetch tool. If your Claude Tag setup runs in an Anthropic-hosted environment, a credential for a GitHub host won't be attached to those calls, and neither will a credential for a host that Claude reaches with the fetch tool.